The Android Video SDK design guidance in the partner-built Zoom plugin sets a boundary for SDK use: "Keep SDK calls in a session controller or ViewModel boundary." In the matching architecture, this component appears as the Session ViewModel / Controller, which sits between the Android UI layer and the Zoom Video SDK for Android. The plugin is one of the Claude plugins in Anthropic's knowledge-work-plugins GitHub repository.